A flower delivery service hits two refusals in one afternoon. Its developer can't save a new secret for the courier-routing host because an older one overlaps it, and a script that tries to remove the older one is turned away too.

Both come from one read-only credential in a Bundle, the collection that the Claude Tag API (beta, for Claude Enterprise organizations only) uses for instructions, repositories, plugins, credentials and domain entries.

* `credential_host_in_use`, status `409`, means that the request's `allowed_hosts` covers a host that a read-only credential in the Bundle also covers. `error.details.credential_id` identifies that credential.
* `credential_read_only`, status `400`, answers an attempt to update or delete a read-only credential. Such a change is made in claude.ai.

The developer can either leave the routing host out of the request, or open claude.ai and remove the host from the read-only credential.